**Q: Who actually calls my weather function when Claude asks for it? With the SDK's tool runner I never see a line of my code that invokes it.**

The runner calls it. The tool runner, in beta in the Claude SDKs, is an iterable that yields Claude's messages one by one. On every iteration it checks whether Claude requested a tool use. When Claude did, the runner executes the tool, sends the result to Claude automatically, and then yields Claude's next message to your loop.

Your loop body can simply observe, as in this PHP example where `$runner` is an existing tool runner:

```php
foreach ($runner as $message) {
    foreach ($message->content as $block) {
        if ($block instanceof BetaToolUseBlock) {
            echo "[Tool call: {$block->name}]\n";
        }
    }
}
```

That code only prints tool names, and the runner still performs the execution and returns the results.